**To port `isinstance(x, dict)`, I believe a prototype check is more faithful than listing the classes that aren't tables. Did the code-migration-kit's toml report agree?**

It did. In Anthropic's code-migration-kit-with-claude-code repository, Amendment 6 of the run1-toml difference report dealt with `isTable`, the check for whether a value is a TOML table in the TypeScript ports of toml 0.10.2's encoder. The migration inventory had phrased it as an exclusion list, and the report proposed replacing that with a positive definition:

```ts
Object.getPrototypeOf(v) === Object.prototype || proto === null
```

The report called this the faithful image of Python's `isinstance(x, dict)`. It also proposed assigning `isTable` a home module, because its semantics had been specified but its location had not.